During a busy release morning, Ahmed finds a session missing one repository. He starts auditing permissions, then rereads the log and notices that the wording isn't the one he knows: it says `could not read context source`.

Ahmed looks after runners, the processes that execute cloud sessions for Claude Code self-hosted environments, in public beta on Team and Enterprise plans. Two similar log lines have different meanings. `could not access context source` reports that the git host refused the runner's access check. `could not read context source` means the git host kept answering HTTP `429`, or a wrapper installed as `git` kept exiting `75`. The runner skipped that repository.

To retry, Ahmed starts a new session. The runner also tries the repository again each time the original session starts on a runner.